**The "(plugin:plugin-name)" label in `/help`**

"(plugin:plugin-name)" is the label that Claude Code attaches in `/help` to a slash command supplied by a plugin, with the plugin's own name standing in place of `plugin-name`. The command name itself comes from the Markdown file that defines it. In the example given by the plugin-dev plugin's command-development reference, the file `plugin-name/commands/foo.md` is listed as `/foo (plugin:plugin-name)`, and `bar.md` in the same folder is listed as `/bar (plugin:plugin-name)`.

```
plugin-name/
├── commands/
│   ├── foo.md            # /foo (plugin:plugin-name)
│   └── bar.md            # /bar (plugin:plugin-name)
```